Not every call to Anthropic's Compliance API authenticates with a Compliance Access Key or a Console Admin API key. A bare 404 `Not found` can be a sign that the request needs another kind of credential. Integrations on Claude Platform on AWS, or on Claude Models on Google Cloud (Anthropic managed), supply the credentials of that platform. A request that reads a flagged message replaces the key with an access token for flagged messages.